**Q: Old habit: I paste an API key into every new project. Is that still the suggested way to develop locally against the Claude API?**

An API key still works, but the recommendation for local development is to sign in with `ant`, Anthropic's command-line tool. Once it is installed, run:

```bash
ant auth login
```

Your browser opens. On the first sign-in you select an organization, if you belong to more than one, and then a workspace. From then on the SDK and the CLI use those credentials automatically, unless `ANTHROPIC_API_KEY` is set, so check for a leftover key from your old setup. This advice covers local work. Code running in CI or on a server with an identity provider should use Workload Identity Federation instead.